`budget` is an optional argument of `anthropic_beta_deployment` in the Anthropic Terraform provider. It is an enforced spend ceiling that is copied onto each session created from the deployment, at session-creation time. The amount is in cents, so "500" means $5. The ceiling applies per session, not across runs. When `budget` is omitted, sessions have no spend cap of their own.